**Box properties and `radius`**

The box properties of a Claude Code mod's message `style` are `backgroundColor`, `radius`, `borderColor`, `borderWidth`, `shadow`, `fill`, and padding such as `padding` or `paddingTop`. A `radius` list of four values runs top left, top right, bottom right, bottom left. This JavaScript gives your messages a tighter bottom-right corner:

```javascript
const style = {
  UserMessage: { backgroundColor: '#1d5fd1', radius: [18, 18, 4, 18], padding: 12 },
}
```

Passed to `$.theme.set`, the style shows in the Desktop app's Code tab on Claude Code v2.1.329 or later.